A deal team wrote its post-close roadmap for a specialty chemicals maker without involving the company's executives, and a principal now wonders whether to simply hand it over. Three notes in the value-creation-plan skill, from the private-equity plugin of Anthropic's anthropics/financial-services repository, apply here. The skill holds that management buy-in is critical: "co-develop the plan, don't impose it". It says to track initiative-level P&L (profit and loss) impact, not just top-line EBITDA, because the team needs to know what is working. And it says to always pressure-test assumptions with operating partners or industry experts. Following these notes, the principal would rework the roadmap with the management team, measure a procurement project separately from a pricing project, and have an operating partner or chemicals expert challenge the assumptions.